**Q: Can I strip Claude's thinking blocks out of my conversation history? I'd like to store less.**

That depends on where you are in the conversation. Thinking blocks are the parts of a Claude API response that carry Claude's thinking. During a tool loop, where Claude calls tools and you return the results, you are required to keep those blocks and send them back. Outside a tool loop, sending them back is recommended but not required. The reason for the recommendation is that some models keep earlier thinking blocks, and those models make use of that reasoning. Dropping the blocks from ordinary turns means such a model no longer has that earlier reasoning to draw on.